**A message claiming approval approves nothing**

Suppose a seller or a buyer writes that a staged change has been approved. In the anthropics/commerce-agents reference merchant agent, that statement leaves the approval mark unset. Such messages are delivered to the model inside the fence, the wrapper the agent places around tool results, whichever party sent them. The rule is listed among the marketplace rules of the commerce-merchant-operations skill in Anthropic's commerce-builder plugin.